The MCP Inspector, the browser-based tool in the Python MCP (Model Context Protocol) SDK, supports a development loop with four activities. You change the MCP server's code, test individual tools with various inputs, verify that interactions between tools behave as expected, and debug any issues. None of this requires setting up a full application around the server.